**What values can I actually put in `region` when I build an `AnthropicVertex` client? My editor just says it's a string.**

On Claude Models on Google Cloud (Google managed), that string selects one of three endpoint types:

- `"global"` gives you the global endpoint, which is the recommended choice.
- `"us"` or `"eu"` gives you a multi-region endpoint.
- A specific region name, such as `"us-east5"`, gives you a regional endpoint.

You make the choice when you create the SDK client. This Python example uses the recommended global endpoint:

```python
from anthropic import AnthropicVertex

project_id = "MY_PROJECT_ID"
region = "global"

client = AnthropicVertex(project_id=project_id, region=region)
```

Check your model before you name a single region, because regional endpoints serve Claude Sonnet 4.6 and earlier models only.